**Our team runs Apollo Router and Apollo Federation on the backend, and we also ship mobile apps. I assumed the Apollo Skills plugin for Claude Code only handles Apollo Client and Apollo Server. Is that right?**

No, it covers more than those two. The Claude marketplace listing for Apollo Skills names nine Apollo GraphQL tools and technologies: Apollo Client, Apollo Server, Apollo Federation, Apollo Connectors, Apollo Router, the Rover CLI, Apollo iOS, Apollo Kotlin and the Apollo MCP server. Both of your backend pieces, Router and Federation, appear on that list by name. Apollo iOS and Apollo Kotlin are on it too, so check whether your mobile apps use either of them.